A university research computing administrator is writing a reusable Terraform module for several labs. Before designing its outputs, he needs to know everything he can read back after looking up the place where a lab's agents keep their credentials.

That place is a vault, a store of credentials for use by agents during sessions. The Anthropic Terraform provider, currently in public beta, retrieves one through the `anthropic_beta_vault` data source. The data source exposes six read-only attributes: `archived_at`, `created_at`, `display_name`, `id`, `metadata` and `updated_at`. Because they are read-only, his module references them but does not set them. The arguments it can set are the required `vault_id` and the optional `betas`.

```hcl
variable "vault_id" {
  type = string
}

data "anthropic_beta_vault" "lab" {
  vault_id = var.vault_id
}

output "vault_name" {
  value = data.anthropic_beta_vault.lab.display_name
}

output "vault_created_at" {
  value = data.anthropic_beta_vault.lab.created_at
}
```